The manual agentic loop, in which your code sends Claude API requests and runs tools itself, is the recommended way to require human approval for destructive tool operations. Place the gate inline, before the function is called. Code already built on the beta tool runner gates in an SDK-specific way. In Go the check goes in the tool's handler. In C# it goes in `Run`, which returns a "user declined" result. In Java, `runner.setNextParams(...)` takes over from the loop and stops the function.